Anthropic's research prompting practices number three, and they apply to Claude's latest models, such as Claude 4.6 and later, which find and synthesize information from multiple sources effectively. First, provide clear success criteria by defining what a successful answer to the research question looks like. Second, encourage source verification by asking Claude to confirm information across more than one source. Third, when the research task is complex, prompt for a structured approach, for example with competing hypotheses, tracked confidence levels and a research notes file.